# How to choose scopes for exporting and importing Zoom whiteboards

The partner-built Zoom plugin in Anthropic's knowledge-work-plugins repository includes an oauth skill, and that skill's reference file, granular-scopes.md, pairs each Zoom API endpoint with its granular OAuth scopes. A granular scope is a colon-separated string such as `whiteboard:read:export`. The steps below use that reference to pick scopes for moving whiteboards out of and into Zoom.

**1. Cover the export calls.** Creating a whiteboard export uses `whiteboard:write:export` or `whiteboard:write:export:admin`. Two further endpoints share one read pair: getting the export generation status and downloading the export both list `whiteboard:read:export` and `whiteboard:read:export:admin`.

**2. Cover the file calls.** Uploading a file for whiteboard import uses `whiteboard:write:file` or `whiteboard:write:file:admin`. Downloading an imported whiteboard file uses `whiteboard:read:file` or `whiteboard:read:file:admin`.

**3. Cover the import calls.** These scopes are separate from the file scopes. Creating a new whiteboard by import uses `whiteboard:write:import` or `whiteboard:write:import:admin`, and checking the import status uses `whiteboard:read:import` or `whiteboard:read:import:admin`.

**4. Pick a variant for each call.** In the reference, every endpoint in the Whiteboard Export, File, Import, Project and Settings groups lists two forms, an unsuffixed scope and one ending in `:admin`. That pattern does not carry over to the Zoom Account "Accounts" endpoints, which use only `account:` scopes ending in `:master` or `:admin`, with a `:master` scope present on every one of them.

The unsuffixed scopes for all seven export, file and import endpoints come to six strings:

```
whiteboard:write:export
whiteboard:read:export
whiteboard:write:file
whiteboard:read:file
whiteboard:write:import
whiteboard:read:import
```